**The nudge as a separate user message**

The advisor nudge, a reminder that an executor model should call the beta advisor tool, belongs in its own user message following the tool results. It should not be a sibling block inside the message that carries them. In Python:

```python
messages.append({"role": "user", "content": results})     # tool_result blocks
messages.append({"role": "user", "content": NUDGE_TEXT})  # the reminder string
```

The Messages API accepts consecutive user messages. Anthropic's testing on Claude Haiku 4.5 and Sonnet executors found them equivalent to a sibling block, and the separate shape keeps the reminder visibly distinct from tool output.